The `resources` parameter tells Claude Managed Agents what to attach to a session's container, the isolated compute instance where the agent's tools execute, when it starts up. It is an optional array that accepts three kinds of item: files, GitHub repos and memory stores. One kind has a restriction. Memory stores are session-create-only, so `resources.add()` cannot attach one to a session that already exists.